**"Give AI the context and goals it needs"**

"Give AI the context and goals it needs" is a part of AI Fluency for Scientists (beta), a Claude Academy course. It teaches that AIs tend to give generic answers unless they have context about your work. It shows what an AI needs to know to be helpful and how to make that context persist between sessions. Learners end up with an AI that already knows their research, methods and goals, plus five experiments to try with it.